`meeting_token:read:local_recording` is a classic Zoom OAuth scope that allows an app to view a user's local recording meeting token information. The related scope `meeting_token:read:admin:local_recording` allows an app to view the same kind of information for an account's users. Each scope has one associated API, Get a meeting's join token for local recording. Both are documented in the classic scopes reference of the Zoom plugin for Claude, which follows Zoom's developer docs.